Sett's production time for playable ads fell sharply once Claude was in its agentic system, according to Anthropic's case study. Earlier, one ad took about a month of human planning, design, creative coding and iteration, and the last-mile work, the human effort remaining after AI finishes its part, was about one week per ad. With Claude (Opus 4.5) as the core model, that week became 75 minutes.